**`--plugin-dir` in Claude Code**

The `--plugin-dir` flag loads a plugin for one Claude Code session without installing it:

```bash
claude --plugin-dir ./my-first-plugin
```

A plugin loaded this way is present only in sessions started with the flag, so a session launched without it won't have the plugin. Since the path is supplied when the session starts, the plugin directory can be stored anywhere, for example under `~/projects`.